A POST to `/undocumented/endpoint` that carries the query parameter `dog` set to `woof`, a `useful-header` header and a body with `hello` set to `world` fits into one statement with the Anthropic PHP SDK:

```php
$response = $client->request(method: 'post', path: '/undocumented/endpoint', query: ['dog' => 'woof'], headers: ['useful-header' => 'interesting-value'], body: ['hello' => 'world']);
```

Here `$client` is a `Client` instance. You spell out each piece of the HTTP request yourself, and the client contributes its authentication and retry handling. The method doing this is `request`.